**`migrate` and Breaking change 3**

`migrate`, a subcommand of `/claude-api`, explains the preserved-thinking check, the Claude API's requirement that a replayed `thinking` block match the conversation that produced it. It also lists the append-only form of each edit, that is, the version that adds content without changing what was sent. In the migration from Claude Fable 5 to Claude Fable 5.1, the check appears as Breaking change 3 and is presented as a three-step check.